To stop an agent team teammate in Claude Code from going idle before its work passes a check, send it feedback that makes it continue. One route is a script that prints the message to stderr and ends with exit code 2. The other is the JSON output `{"decision": "block", "reason": "..."}`, where the `reason` string is what the teammate reads. Both routes belong to the `TeammateIdle` hook, which Claude Code fires as a teammate finishes its turn. A `{"continue": false, "stopReason": "..."}` reply from a different `TeammateIdle` hook overrides either one and lets the teammate go idle.